Instead of calling tools one by one and handling each result in turn, Claude can write a script in which tools are invoked as functions. Reading a profile, looking up orders and checking inventory then become steps in a single program. That program is run inside the Anthropic-hosted code execution container. On the Claude API this way of composing tool calls is named programmatic tool calling, abbreviated PTC.